An auction-site developer has finished creating an AI listing checker and now has to tell each new run which checker to use. She wonders whether the Java API expects a plain identifier or a structured object.

When creating a Claude Managed Agents session with `client.beta().sessions().create(...)` in the Anthropic Java SDK (beta namespace), either is accepted. The first form passes the agent's ID:

```java
.agent(agent.id())
```

The second form is the typed object, built with `BetaManagedAgentsAgentParams.builder()...build()`. That class and the session's parameter class are imported like this:

```java
import com.anthropic.models.beta.sessions.BetaManagedAgentsAgentParams;
import com.anthropic.models.beta.sessions.SessionCreateParams;
```

Both forms point to an agent that must already exist. Here `agent` is the object returned by `client.beta().agents().create(...)`. Because agents are persistent, her production code should save that ID during setup and supply the saved value for each listing it checks.